**I've got Cowork open in the desktop app and I'm staring at the message box. What's the one thing I should do before typing my request?**

Add a folder from your computer, which you do right from the message box. For each new Claude Cowork task, this is the single most important setup choice, because the folder is where the work lives. Claude reads every file in it: Word documents, Excel files, PDFs, PowerPoint decks, and whatever else is there. When it finishes something, it saves the output back into that same folder. For example, if you point Cowork at a folder holding a budget workbook and a few PDF reports, Claude reads all of them and drops its finished summary alongside them.